**I've been reading about Actively's plugin for Claude, and I assumed its agents only look at what's in my CRM. Have I got that right?**

No, the scope is wider than CRM records. According to the Actively listing in the Claude marketplace, Actively AI's per-account agents, meaning agents that are each dedicated to one account, synthesize across all of a company's internal context. CRM data is one example that the listing gives, alongside call transcripts and emails. The agents also take in external signals and combine them with that internal material. The stated purpose of this synthesis is to drive actionable intelligence.